**Setting a custom role's default effort level**

The Models tab in the Claude Enterprise custom role editor is where a role's default effort level is set. That level applies to new conversations on the role's default model.

1. Click the role you want to edit, or create a new role.
2. Open the Models tab and select a model under Default model.
3. Under Default model, pick an option from the effort level dropdown list.
4. Click "Save changes."

The level chosen can't exceed the organization's effort cap for the default model.